Who ran all those evaluations last week, a person or the nightly bot? A drone-mapping startup answered that with two legacy Usage and Cost API queries, one using `group_by[]=account_id` and another using `group_by[]=service_account_id`.

The Usage and Cost Analytics API (beta) handles both through actors, the identities behind requests. Grouping uses `group_by[]=actor` or `actor_type`, and the identifier is read from `actor.user_id` or `actor.service_account_id`. A single Python SDK call ranks them:

```python
import anthropic

client = anthropic.Anthropic()

rows = client.beta.organization.analytics.usage.list(
    starting_at="2026-09-07T00:00:00Z",
    ending_at="2026-09-14T00:00:00Z",
    group_by=["actor"],
    order_by="requests",
)

for row in rows:
    print(f"{row.group.actor}: {row.usage.requests}")
```

Filtering merges in the same way. The legacy `account_ids[]` and `service_account_ids[]` lists become one `actor_ids[]` list, and the tagged IDs the startup already stores work there unchanged.